**How long `/code-review` and `/code-review ultra` take**

`/code-review`, the local review in Claude Code, finishes in seconds to a few minutes. `/code-review ultra` takes longer, roughly 5 to 15 minutes, because it launches ultrareview, a research preview multi-agent review in a cloud sandbox. The cloud review runs as a background task, so you can keep working in your session or start other commands while it runs, and `/tasks` shows running and completed reviews.